An endpoint administrator wanted tool definitions to load only as needed for her staff on Microsoft Foundry, so she set the `ENABLE_TOOL_SEARCH` environment variable to `true`. Nothing changed in Claude Desktop on 3P (third-party deployments).

That variable doesn't turn on MCP tool search, the on-demand loading of MCP tool schemas, on deployments where it is off by default. The control that works there is the `toolSearchEnabled` key, set to `true`.

The key does more than enable tool search. On these deployments it lifts the experimental-beta suppression for the sessions, so requests also carry Claude Code's other experimental beta headers and fields for that provider. She should set it to `true` only if her proxy or provider forwards and accepts what it will receive. When it doesn't, requests can fail with HTTP 400.